**Partial blocks and approval holds that stop a Claude Tag credential**

Blocking just a few methods or paths of a host is enough for a domain entry to make a credential request fail in the Claude Tag API, which is in beta for Claude Enterprise organizations only. So is holding requests for approval. The affected host may be among the credential's hosts or be its token endpoint, and the entry's Bundle may be any in the organization, wherever it's attached. The error text says "network rule" for the domain entry. Expect status `400` and the code `credential_host_restricted`.